A hospital network whose Claude Enterprise organization has HIPAA readiness enabled runs a quarterly job to collect staff transcripts from Claude desktop apps. Each run yields only about a month of material, though the developer had planned around years of history.

The Compliance API's local session endpoints, which return sessions run on users' machines, follow a shorter rule in such organizations. Captured content is stored for 30 days from capture. When the organization's custom conversation retention period is shorter than 30 days, that shorter period governs. The 6-year default used elsewhere does not apply at all.

A quarterly schedule therefore arrives after most content has expired. The job needs to call `GET /v1/compliance/apps/sessions/local` and fetch transcripts well inside the 30-day window, or inside the custom period when it is shorter. Retention applies to each captured call, so a long session loses its earliest calls first.